**Nudging staff to bring their old chats to the desktop app**

Mei's agency moved from Claude in the browser to Claude Desktop, and her reminder emails about bringing over old conversations go unread.

Claude for Government can show the invitation inside the app. Release 2026.09.24.2 added **Show the Claude for Government Web import banner** under Config > Appearance. For organizations linked to Claude for Government Web, Claude Desktop 2.9939.2 or later showed members a banner inviting them to bring over their chats and projects.

Release 2026.09.30.1 then let the banner come back a few days after a member skipped it, until the member ran the import or had skipped it a few times. That repeat needs Claude Desktop 2.16120.0 or later.

Mei confirms that her organization is linked to Claude for Government Web, turns the setting on, and checks members' app versions against both numbers.